**Improving reliability by narrowing each agent's job**

Reliability can improve when one agent holding dozens of tools is replaced by several agents, each with a focused toolset matched to what it is responsible for. The reasoning, as Anthropic gives it, is that different tasks sometimes benefit from different tool sets, different system prompts or different domains of expertise. Those three differences give the three forms (tool set, system prompt and domain expertise) of what Anthropic's January 23, 2026 article "Building multi-agent systems: When and how to use them" calls specialization.